`client.beta.agents.create()` in the Python SDK builds a Claude Managed Agents coordinator (beta) when given a `multiagent` block. In this example `reviewer` and `test_writer` are stored agents. Disabling `inline_agents` under both `subagents` and `workflows` confines delegation and workflow runs to the agents listed in each `predefined_agents`.

```python
orchestrator = client.beta.agents.create(
    name="Engineering lead",
    model="claude-opus-5-6",
    system="Delegate code review to the reviewer and test writing to the test agent. For a change across many files, start a workflow run.",
    tools=[{"type": "agent_toolset_20260401"}],
    multiagent={
        "type": "multiagent_20261001",
        "subagents": {
            "type": "enabled",
            "predefined_agents": [
                reviewer.id,
                {"type": "agent", "id": test_writer.id, "version": 4},
                {"type": "self"},
            ],
            "inline_agents": {"type": "disabled"},
        },
        "workflows": {"type": "enabled", "predefined_agents": [reviewer.id],
                      "inline_agents": {"type": "disabled"}},
    },
)
```